Bash commands, file operations and code all need somewhere to execute, and with Claude Managed Agents (beta) that place is not where the agent loop runs. Take an agent asked to write a script to a file and then run it. The loop proceeds on Anthropic's orchestration layer, while the file write and the script's execution take place in the agent's workspace. That workspace is the per-session container, which Managed Agents provisions for each session started from an agent config.